# Context window size in Claude Code on Microsoft Foundry

When Claude Code runs through Microsoft Foundry, two window sizes matter: 200K tokens and 1M tokens. Which one a session gets depends on the model, on whether Claude Code recognizes the deployment name, and on the Claude Code version. The marker `[1m]` is a suffix added to a deployment name in a model variable to reach the larger window.

The first group of models has 1M by default. It contains the Fable models, Sonnet 5 and later, Haiku 5.5, and Opus 4.7 and later. As long as Claude Code can match the deployment name to one of these models, the `[1m]` suffix is unnecessary. Older releases behaved differently: before v2.1.287, the Fable models and Opus 4.7 and later required the suffix and used a 200K window without it.

Opus 4.6 and Sonnet 4.6 form the second group. They get the 1M window once you add `[1m]` to the end of the deployment name in `ANTHROPIC_DEFAULT_OPUS_MODEL` or `ANTHROPIC_DEFAULT_SONNET_MODEL`.

A third case covers deployment names that Claude Code cannot tie to any model. It assumes 1M for them by default, so you should set the real window when the deployed model accepts less. Versions earlier than v2.1.323 assumed 200K for an unmatched name, and on those versions you append `[1m]` in the model variable if the model accepts 1M.

Anyone who prefers to stay at 200K can opt out with one variable:

```bash
export CLAUDE_CODE_DISABLE_1M_CONTEXT=1
```